A stray empty bullet seen after accepting tracked changes with pandoc or LibreOffice is an artifact of that view, not a flaw in the Word document. Word makes a fully deleted paragraph vanish, but two tools can leave the emptied paragraph behind. `pandoc --track-changes=accept` never joins it to the next one. The LibreOffice route joins it correctly unless an empty spacer paragraph follows the deleted one. The reliable place to confirm a paragraph deletion is the XML. That LibreOffice route is `python scripts/accept_changes.py in.docx out.docx`, which Anthropic's docx skill provides for making a clean, all-accepted copy.